**Decision guide: should your application use Claude API prompt caching?**

Prompt caching makes Claude API requests faster and cheaper by reusing content that was already sent to Claude. Four questions show whether it fits an application.

**Do you resend identical content?** This is the deciding condition. Caching helps only when the repeated content matches exactly. An application whose requests share nothing gains nothing from it.

**What kind of content repeats?** Three kinds benefit in particular:

- Large system prompts, such as a 6K token prompt for a coding assistant
- Complex tool schemas, such as detailed definitions covering several tools
- Message content that recurs across requests

**Is that content stable?** The feature works best when tool schemas are consistent across requests, the system prompt holds steady, and the application makes multiple requests with similar context. An assistant that sends one fixed prompt and one fixed toolset on every call is a strong candidate. One that rewrites its system prompt for each call is a weak candidate for caching that prompt.

**How often do requests arrive?** Match the traffic to a cache lifetime:

| Need | Option |
|---|---|
| The content is reused within 5 minutes | The default 5-minute cache, which refreshes on each use at no extra cost |
| A longer window is required | The opt-in 1-hour duration, at additional cost |
| Content must be kept long term | Prompt caching is not designed for this |

The feature targets relatively frequent API usage, so an application with steady traffic and a large, unchanging prompt or toolset answers all four questions favorably.